Self-hosted workers let you run the tool calls of Claude Managed Agents sessions on hosts that you operate, but they leave the HIPAA status of the deployment unchanged. Managed Agents is not eligible for HIPAA, and that ineligibility applies to all of its sub-features, self-hosted workers included. The prebuilt workers are in beta on the Claude API and Claude Platform on AWS.